**Changing a session's title more than once (Python Agent SDK)**

A session's title can be changed repeatedly without harm in the Python Agent SDK. Each change appends a custom-title entry to the session, and the latest one is the title that counts. The synchronous function that does this is `rename_session()`. It locates the session by UUID, within `directory` if one is passed and across all project directories otherwise. After the two calls below, the title is "Refactor auth module".

```python
from claude_agent_sdk import rename_session

session_id = "550e8400-e29b-41d4-a716-446655440000"
rename_session(session_id, "Auth work")
rename_session(session_id, "Refactor auth module")
```